An onboarding script for a fitness-studio booking product has a TODO: fetch the current file of companies that Anthropic treats as qualifying. That file is the eligibility list for zero data retention (ZDR), available once the company accepts the Platform Zero Data Retention terms.

Fetching it takes two requests, which work only on the Claude API. The first finds the newest version for the `efs_edc_20261119` policy, and the second downloads that version's CSV by its `id`. In the Python SDK:

```python
client = anthropic.Anthropic()

page = client.beta.user_profiles.eligibility_lists.list(
    policy="efs_edc_20261119",
    limit=1,
)

for version in page.data:
    file = client.beta.user_profiles.eligibility_lists.download(version.id)
    file.write_to_file("eligibility_list.csv")
```

Both requests are in beta and need `platform-efs-attestation-2026-11-05`. The SDK and the CLI send that beta automatically, so the code doesn't set it.